A podcast show-notes generator is being moved to a different Claude model. The developer copies every existing option into the update, receives a 400 error, and worries that the live agent is now half changed.

On Claude Managed Agents (beta), an agent's `model` field holds the model ID and can hold settings too: `effort` for the effort level, `speed` for fast mode, and `inference_geo` for where inference runs. If an update includes a setting that the new model doesn't support, the API returns a 400 error and leaves the agent as it is. When that is the cause, the show-notes agent still has its previous model and settings.

The developer can then resend the update without the unsupported setting, keeping the others. Those must be included because an update to a new model replaces the whole `model` value and resets anything left out.